**`view`: images and long files**

`view`, in the tool description that Claude has for the Claude API memory tool, displays image files (`.jpg`, `.jpeg` and `.png`) and truncates the text view of any file longer than 16,000 characters. Your client-side handler should therefore be ready for two kinds of request: `view` calls whose path points at an image, and follow-up calls on long files that use `view_range` to ask for particular lines. The memory tool is available on all Claude 4 and later models.